# Troubleshooting: A Small Business Plugin Skill That Never Runs

When a skill built by the build-agent skill in Anthropic's Small Business plugin does not run, the plugin's skill authoring reference (`skill_authoring.md`) points to several possible causes.

**Does the frontmatter parse?** The YAML block at the top of `SKILL.md` should hold only `name`, `description`, `allowed-tools`, `license`, `metadata`, `compatibility` and `version`; the parser may reject anything else. Confirm that `name` is identical to the folder name, in lowercase with hyphens and no underscores, and that `description` is a single third-person paragraph.

**Is a parser-breaking pattern present?** Cowork, one of the places the plugin is installed, has a YAML parser that two patterns break. One is a description holding both square brackets and pipes; rewrite the usage as prose. The other is a square-bracketed placeholder wrapped in double asterisks, especially in a fenced code block; switch to plain angle brackets.

**Does the description use the owner's words?** Nothing but the description decides whether a skill fires. It must say concretely what the skill does and then list the phrases the business owner really says. An owner who says "the carrier file" needs "carrier file" in the description, or the skill sits unused while the task is done by hand.

**Is the trigger too cautious?** The reference recommends erring toward over-triggering. An unneeded firing costs one sentence, while silence at the wrong moment costs the owner an afternoon and convinces them that the whole thing doesn't work.

**Is it registered, and is its connector live?** The skill belongs in the routing table of `smb-router`, the plugin's router, with its trigger phrases and any required connector. The router refuses to route to a skill whose required connector isn't connected.